**Q: I figured I could add the S&P Global Plugin to Claude Cowork without paying for a Claude plan. Is that so, and what are the steps?**

That isn't so. The plugin's README says using it in Cowork requires a paid Claude plan (Pro, Max, Team or Enterprise) and the Claude Desktop app for macOS or Windows. With those in place, the installation goes like this:

1. Open Claude Desktop and go to the **Cowork** tab.
2. Click **Customize with Plugins**.
3. Select **Personal** in Browse Plugins.
4. Click the plus sign "+" to add the plugin.
5. Authenticate with your S&P Global credentials when prompted.